Nadia writes a gadget newsletter and compares products for nearly every issue. She keeps her long instructions for Claude in a notes file and pastes them in each time.

Claude in Chrome, the browser extension available on paid plans, can replace the notes file with a skill, which is a saved workflow that Claude follows again on request. It suits work repeated regularly, such as product research.

Once Nadia has a comparison workflow she likes, she asks Claude to save it as a skill. The next time she is weighing options, she types "/" and selects the skill, and Claude follows the same directions. Anyone who still has the classic side panel can save a previous prompt as a shortcut instead, by clicking the shortcut icon below it.